**Our runbook for the Claude Enterprise MCP tunnel has a line that says "get an Owner to check the config". Can I drop it? It slows us down.**

Keep it. The tunnel's setup component can't detect a wrong tunnel domain, so a person has to catch the mistake. Ask an Owner to open the tunnel's page in claude.ai and compare its tunnel ID and domain with the values that you wrote for the deployment.

Where those values live depends on how you deploy. With Docker Compose they are in `.env`, as `TUNNEL_ID` (which starts with `tnl_`) and `TUNNEL_DOMAIN` (which looks like `abc123.tunnel.anthropic.com`). With Helm they are in `values.yaml`. The Owner checks both the ID and the domain.